**`unset` before Docker Compose commands**

This `unset` command prepares the terminal in which you run Docker Compose commands for a self-hosted Claude Managed Agents stack:

```bash
unset ANTHROPIC_BASE_URL ANTHROPIC_API_KEY ANTHROPIC_AUTH_TOKEN
```

If you skip it while those variables are set, Compose hands their values to your server, and the server uses them when it calls the model. Run it ahead of tasks such as the restart that turns on the Files API (preview).